Island ferries get cancelled in rough weather, and on those days the operator's status page often hangs. A harbour-taxi dispatcher's assistant, running `claude-sonnet-5-5` with the browser use tool (`browser_toolset_20260801`), catches the timeout and sends back `Error: navigation failed`.

That wording leaves Claude with nothing to act on: no address, no cause, no duration. Claude reads the error text that the executor (the application code that drives the browser) returns and adapts to what it says, so the text should be specific:

```json
{
  "type": "tool_result",
  "tool_use_id": "toolu_01EgTXj1FjE2FCTt2zNFWLao",
  "toolset_name": "browser",
  "is_error": true,
  "content": "Error: Navigation to https://example.com/status timed out after 30 seconds. The page may be unavailable."
}
```

This message names the URL, says how long the executor waited, and offers a likely reason. Like every browser error result, it carries no `browser_state` block.